**Q: Do names matter for Claude tool functions? Mine is called `f1(x)`.**

They matter, so rename it. A tool function is a Python function that Claude can call when it needs extra information, and one of the best practices for writing one is to use descriptive names. The guideline applies in two places: the function name and the parameter names should both clearly indicate their purpose. `f1(x)` fails on both counts. Compare this signature from the Claude Academy course on Claude with Google Cloud's Vertex AI:

```python
def get_current_datetime(date_format="%Y-%m-%d %H:%M:%S"):
```

The name `get_current_datetime` says what the function returns, and `date_format` says what the argument controls. A weather tool named `get_weather` follows the same pattern.